An engineer at a ticketing startup creates an agent that talks to GitHub without trouble, but starting a session returns a 400 error. The environment was set up as `limited`, and nobody revisited its network settings after adding the GitHub connection.

Claude Managed Agents (beta) runs a check here. With a `limited` environment, session creation fails with a 400 when the agent declares an MCP (Model Context Protocol) server whose host is missing from `allowed_hosts`. The GitHub MCP server's URL is `https://api.githubcopilot.com/mcp/`, so its host is the one being checked.

Two fixes are available. The engineer can add the host to `allowed_hosts` (Java and PHP: `allowedHosts`; C# and Go: `AllowedHosts`). Alternatively, setting `allow_mcp_servers` to `true` in the environment's networking turns the check off. That flag is `allowMcpServers` in Java, `allowMCPServers` in PHP, `AllowMcpServers` in C#, and `AllowMCPServers` in Go.